**Security review question: how risky is a mistyped provider address for Anthropic?**

*A colleague says a typo in `required_providers` is harmless, since the worst case is a failed install.*

The worst case is credential exposure. Any Terraform provider that you install for this purpose runs with access to your Anthropic credentials. If the address points to someone else's provider, that code could read them. For the Anthropic Terraform provider (in beta), exactly one address is official: `anthropics/anthropic`. Note the plural `anthropics` before the slash and the singular `anthropic` after it.

```hcl
terraform {
  required_providers {
    anthropic = {
      source = "anthropics/anthropic"
    }
  }
}
```

When you review a pull request that adds or edits this block, compare the `source` string with that value character by character, and reject anything else before `terraform init` is run.